# Design note: a browser client that survives restarts (TypeScript Claude Agent SDK)

**Goal.** Our chat client follows a Claude Code session from the browser and must explain interruptions to the user.

**Transport.** We use the browser SDK's SSE (server-sent events) transport. Version 0.3.267 gave it two functions, `getCcrEvent(query, message)` and `getSseLastSequenceNum(query)`, and three SSE options: `fromSequenceNum`, `onCatchUpTruncated` and `onDeliveryUpdate`.

**Interrupted turns.** The field `resume_reason` arrived in 0.3.268 on assistant, stream-event and result messages, where it marked only the automatic re-run of a turn cut off by a host restart. That release also made the re-run's `user_message_uuid` point at the interrupted turn's last user prompt, so we attach the reply there. With partial messages on, 0.3.269 stamped `user_message_uuid`, `user_message_uuids` and `resume_reason` on both the turn's first stream event and its first complete assistant message. The client therefore expects them twice. Version 0.3.290 also set them on a turn that a restarted worker resumes from a permission answer or from in-flight tool calls.

**Stopped background tasks.** A `task_notification` message with `reason: "worker_restart"` (added in 0.3.273) means that a worker process restart stopped the task. We show that cause beside the task.

**Host hooks.** If the host's `Stop` or `SessionStart` hook callback times out, 0.3.273 puts a one-line notice in the transcript, once, until the host answers again.

**Open permission prompts.** Version 0.3.268 made `pending_permission_requests` a constant part of the `initialize` success response, empty when nothing waits. That lets the client separate "nothing pending" from an older CLI.